**I heard Claude Haiku 3.5 was shut off on every platform in February 2026. True?**

Only partly. On February 19, 2026, Claude Haiku 3.5 (`claude-3-5-haiku-20241022`) was retired on the Claude API, where requests to it return an error. At that time it remained available on Amazon Bedrock and Google Cloud, so the retirement did not reach every platform.

For applications on the Claude API, the recommended upgrade is Claude Haiku 4.5. Researchers who need to keep working with Claude Haiku 3.5 can request ongoing access through the External Researcher Access Program.